`terminalSequence` is an optional string on `SyncHookJSONOutput`, the synchronous hook return type in the TypeScript Agent SDK reference. It contains a terminal escape sequence, such as an OSC 9 or OSC 777 desktop notification, that Claude Code emits on the hook's behalf. The permitted content is BEL plus the notification and title OSCs 0, 1, 2, 9, 99 and 777. If the value includes anything else, the whole value is ignored. Only the interactive Claude Code CLI emits the sequence, and the Agent SDK ignores the field.

```typescript
// Field of SyncHookJSONOutput
terminalSequence?: string;
```